**Which plugins `--channels` accepts during the research preview**

Claude Code's `--channels` flag opts channel plugins into a session so they can push events into it. During the research preview it accepts only plugins on the effective allowlist. That is the Anthropic-maintained list, whose default approved set is the channel plugins in claude-plugins-official, or your organization's list if an admin has set `allowedChannelPlugins`. Pass a plugin that isn't on the effective allowlist and Claude Code starts normally, but the channel doesn't register. The startup notice tells you why.